**Where to look up the Claude Agent SDK**

Someone searching for guidance on building agents with the Claude Agent SDK, in TypeScript or in Python, should go to the Claude Code docs. Before the rename, when the product was the Claude Code SDK, its documentation location was simply the Claude Code docs. After the rename the pages were gathered in one place within that same site, a dedicated section called Agent SDK.